**The Claude compliance feed shows the latest events at the top. Can I flip it and read from the beginning?**

Yes, set `order=asc`. The `order` query parameter of the Compliance API's `GET /v1/compliance/activities` sorts by each activity's `created_at` timestamp. Its default, `desc`, puts the newest activities first. The other value, `asc`, returns the oldest first and is meant for incremental sync.

```
GET /v1/compliance/activities?order=asc
```

The pagination cursors `after_id` and `before_id` are relative to the order you pick. If you do sync with `asc` and `after_id`, remember that activities become queryable after a short asynchronous ingestion delay, and late arrivals timestamped behind your cursor get skipped unless you re-poll an overlap window.